**Giving the demo agent the ability to look things up**

At stage 0 of the guided demo in the Agent SDK Workshop (`anthropics/agent-sdk-workshop`), the agent has no tools and can only chat. Looking things up is the first capability it gains, and the Python Claude Agent SDK supplies it through `@tool` together with `mcp_servers`. The `config.py` switch that unlocks this is `ENABLE_TOOLS`, and flipping it marks stage 1.